The Ontora connector in the Claude marketplace lists five tools related to organization and account information. Two have the organization in their names: `get_organization_entity` and `resolve_organization_names`. The remaining three relate to the account and its workspaces: `get_profile`, `get_my_permissions` and `list_connected_workspaces`. Access through the connector follows the user's Ontora workspace membership and permissions.